# Error message reference for Claude for Google Workspace

Claude for Google Workspace is the beta extension that lets Claude edit the open file in Google Docs, Sheets, and Slides, on Pro, Max, Ultra, Team, and Enterprise plans. Four messages are explained here in the order a user might meet them.

**At install: "This application is not allowed by your administrator"**
The Google Workspace organization refuses Marketplace apps that are missing from its allowlist. The setting belongs to Google, so only the Workspace admin can clear it, either by allowlisting Claude or by admin-installing it.

**At sign-in: "Claude for Google Workspace needs a Claude account"**
An earlier sign-in to a Claude add-in used an API key, Amazon Bedrock, Google Vertex AI, or a gateway. The Google extension accepts none of these. Sign in with a Claude account, through SSO if the organization uses it.

**In a file: "This document's Claude add-in script is out of date"**
The file is still being served an older version of the extension by Google. Reload it and reopen Claude. If several minutes pass and the message remains, come back to it later.

**During a task: "Exceeded maximum execution time"**
One extension operation may run for six minutes before Google ends it. The same limit explains a task that stops partway. Tell Claude to continue, or divide the request into smaller pieces, such as a single spreadsheet tab or ten slides per request.

Of the four, the install message is the one that needs an administrator. A user can respond to the other three alone.